**I assumed the MoSPI server only handles headline economic numbers like GDP and inflation. Am I wrong?**

That assumption is too narrow. GDP and inflation are covered, but MoSPI's MCP server, the piece that connects AI assistants to India's national datasets, reaches into several other subjects. The MoSPI listing in the Claude marketplace also names employment, industrial production, higher education, health, energy, environment and trade. It ends that series of topics with "and more," so the nine named subjects are not presented as the complete set. Someone studying Indian higher education or energy is therefore within the stated coverage, just as someone tracking GDP is. MoSPI stands for the Ministry of Statistics and Programme Implementation, Government of India.